Part of an enterprise customer's committed Anthropic spend can go toward partner solutions, provided the customer is eligible. The solutions in question are the agents and products in Claude Marketplace, where teams find partner tools and services for Claude. Anthropic's November 4, 2026 changelog entry put it this way: "Eligible enterprise customers can apply a portion of their committed Anthropic spend toward these solutions."